`docker compose logs tunnel-client` is the final check after a new connect token is deployed on a Docker Compose install of a Claude Enterprise MCP tunnel. Run it in the deployment directory once the service has been recreated:

```bash
docker compose up -d --force-recreate --no-deps tunnel-client
docker compose logs tunnel-client
```

The output has two tests to pass. It must contain `relay authenticated`, and it must contain no `at capacity` line. When either test fails, find the cause in the list of tunnel client errors.